**How to give a research agent web access and room for longer skills**

Suppose that agents on your self-hosted Claude Managed Agents server should read vendor documentation on the web and use skills, each defined by a `SKILL.md` file with a `name` and a `description`. Make these changes in the server's settings file: `compose.config.yaml` on Docker Compose, or the `server.config` Helm value on Kubernetes.

**Step 1: turn on the tools.** `web_tools.enabled` (`CMA_WEB_TOOLS__ENABLED`) governs both `web_search` and `web_fetch`. Its default is `false`, but adding any other `web_tools` setting changes the default to `true`, so steps 2 and 3 enable the tools by themselves. To prepare the other settings while the tools stay off, write `false` explicitly.

**Step 2: pick one domain list.** `web_tools.allowed_domains` (`CMA_WEB_TOOLS__ALLOWED_DOMAINS`) names the only domains that agents can read, and an entry such as `example.com` includes its subdomains, such as `docs.example.com`. `web_tools.blocked_domains` (`CMA_WEB_TOOLS__BLOCKED_DOMAINS`) names domains that no agent can read. Use one of the two, never both. A short list of known vendors fits the allow list.

**Step 3: bound page size.** `web_tools.max_content_tokens` (`CMA_WEB_TOOLS__MAX_CONTENT_TOKENS`) is the most tokens of a single fetched page that `web_fetch` hands to the model. It has no default.

**Step 4: check skill lengths.** A skill's `name` can be as long as `skills.max_name_chars` (`CMA_SKILLS__MAX_NAME_CHARS`), which is `64` by default and can rise to `255`. Its `description` is limited by `skills.max_description_chars` (`CMA_SKILLS__MAX_DESCRIPTION_CHARS`), `1024` by default. A 90-character name needs a higher first limit or a shorter name.

**Step 5:** restart the servers and check that they started.